**Rules for returned `thinking` blocks on Claude Opus 5.6**

`thinking` blocks that go back to the Messages API alongside tool results must match what Claude Opus 5.6 sent. Three kinds of change lead to a 400 error: editing a block, changing the order of the blocks, and dropping some of them. The safe practice is to echo the whole assistant message just as it arrived. Empty `thinking` blocks, which are the default on this model, are part of that message and need to stay in it.